**Q: I was browsing the Zoom plugin in anthropics/knowledge-work-plugins and found a file about calendars. What is it, and did someone write it by hand?**

That file is `references/calendar.md`, part of the rest-api skill in the partner-built Zoom plugin (full path `partner-built/zoom-plugin/skills/rest-api/references/calendar.md`). It is an endpoint inventory for the Zoom Calendar API, and it describes itself as authoritative for that product area. It mirrors the official OpenAPI document that Zoom publishes on the Zoom API Hub. The HTTP methods and paths in it were generated from that OpenAPI document's `paths` object. For each operation, it gives the method, the endpoint path, a short summary and the operation ID, grouped by tag.